# Decision guide: which ChartMogul tools match a team's question

ChartMogul's MCP (Model Context Protocol) server, offered as a plugin in the Claude marketplace, was built for founders and for go-to-market, product and finance teams. Its listing says the server can help investigate business performance, identify growth opportunities, uncover churn drivers, explore customer relationships and answer complex questions about a SaaS business. The listing names its tools without describing them, so the matches below rest on the tool names.

**When the question is about cash.** Three tools share the cash flow prefix: `cash_flow`, `cash_flow_analytics` and `cash_flow_summary`.

**When the question is about currencies.** The plugin has `currency_fluctuation` and `currency_fluctuation_summary`.

**When the question is about lost customers.** Uncovering churn drivers is one of the uses the listing names, and two tools are named for churn: `churn_summary` and `churned_subscribers`.

**When the question follows groups of customers over time.** Such groups are called cohorts, and the relevant tools are `cohorts` and `cohorts_summary`.

**When the question is about the size or makeup of the subscriber base.** Here the candidates are `customer_count` and `free_and_paid_subscriber_movements`.

**When reference material is needed.** The plugin also provides two reference tools, `cfl_reference` and `cfl_reference_for_plan_filters`; the second has plan filters in its name.

Going by names, a finance team would find the cash flow and currency tools closest to its work, while a product or go-to-market team studying why subscribers leave would find the churn and cohort tools closest to its own.